# Troubleshooting: a Claude API request missed the prompt cache

**Symptom.** Your requests use `cache_control`, the setting that controls prompt caching on the Claude API, yet a request misses the cache and you lose the pricing benefit that you expected.

**First step.** Use cache diagnostics. This Claude Platform feature exists to find out why a request missed the prompt cache. Check whether it needs a beta header before adding it.

**Prompt caching pitfalls to check**

- *Invalidating changes.* Certain changes invalidate the cache. Compare what your application changed between requests against the documented list.
- *Duration.* Prompt caching offers cache durations. Confirm which one you use and how it compares with the gap between your requests.
- *Concurrency.* The timing of concurrent requests is a known pitfall, so review it if your application sends several at once.
- *Pre-warming.* The cache can be warmed in advance, but pre-warming rejects certain things. Verify that your warm-up step was accepted.

**Other features in the same request**

Did you add instructions partway through the conversation? On models that accept it, the Claude API lets you append a system message mid-conversation, and its effect on the prompt cache is documented. A variant called turn-scoped messages has a beta header of its own. Read up on the cache effect before concluding that such a message caused the miss.

Is fast mode involved? It interacts with caching, so review that interaction too. Fast mode runs only on specific supported models (a beta header is required for some), has rate limits and comes with a documented fallback pattern. Note which requests used it when you investigate a miss.